**My loop quits as soon as the session goes idle, but the agent clearly wasn't finished. Doesn't idle mean done?**

No. In Claude Managed Agents, a `session.status_idle` event on the session's event stream can be temporary. A session may go idle between parallel tool executions, while it waits for your client to approve a tool call with a `user.tool_confirmation` event, or while it waits for your client to return the output of a custom tool with a `user.custom_tool_result` event. If your loop exits on the event type alone, it can leave in the middle of the work. Read the idle event's `stop_reason.type` before deciding: keep reading when it is `requires_action`, and exit when it is any other value or when `session.status_terminated` arrives.